A solo developer's app relies on a tiny date-formatting package that nobody seems to maintain anymore. She uses two functions from it. When she runs OpenSSF Scorecard, a tool that scores dependencies on signals like branch protection, fuzzing coverage, signed releases and maintainer activity, the package scores poorly.

Anthropic's guidance "Preparing your security program for AI-accelerated offense" calls its answer "AI vendoring." It notes that some small dependencies will score poorly on the OpenSSF Scorecard, perhaps because they aren't actively maintained, and says you shouldn't continue to rely on them. Anthropic advises that you consider having a large language model write its own code to reimplement the functionality you actually use. In her case, that means the two functions she calls rather than the whole package.